A print shop runs two Claude API features and has a bug report for each. Its order agent on Claude Opus 5.6 checks paper stock through tools, then overlooks the note handing the job to the finishing team. Its sheet counter on Claude Sonnet 5.6 sometimes returns a wrong figure.

Each symptom matches a wording pitfall of that model. Claude Opus 5.6 might ignore a decision or handoff note that follows tool results, so the note should open with a line introducing it, for example "A handoff note for this job follows."

Claude Sonnet 5.6 might miscalculate when asked for only a number, unless the instruction precedes the question in the user message:

```json
{
  "role": "user",
  "content": "Reply with only a number. How many sheets do 450 flyers need at 4 per sheet?"
}
```